An analyst on a market-research product starts an agent with the wrong brief and watches it keep crawling through irrelevant work. The developer on call wants it halted now and cleaned up afterward, and her first idea is to strip the analyst's permissions on the Google Cloud project.

The agent is a Managed Agents session on Claude Models on Google Cloud (Anthropic managed), the Claude API that Anthropic operates behind a Google Cloud project. Removing permissions won't help, because access is checked when a session is created and not while it runs.

Stopping the session takes two steps in order:

1. Send the running session a `user.interrupt` event by itself, with no other events alongside it.
2. Wait until the session is `idle`, then archive or delete it.

She sends the interrupt through the platform's SDK client, sees the session reach `idle`, and archives it.